**Q: Is there a full C++ example for showing remote screen shares with the Zoom Video SDK on Windows, something beyond fragments?**

Yes. The partner-built Zoom plugin in Anthropic's knowledge-work-plugins repository has a screen share subscription guide for the Zoom Video SDK on Windows, and it contains a complete class called `ScreenShareManager`. The class derives from `IZoomVideoSDKDelegate`, the SDK's callback interface, and its constructor takes an `IZoomVideoSDK*` and the `HWND` of the window that shows the share:

```cpp
class ScreenShareManager : public IZoomVideoSDKDelegate {
private:
    IZoomVideoSDK* sdk_;
    HWND mainShareWindow_;
public:
    ScreenShareManager(IZoomVideoSDK* sdk, HWND shareWindow)
        : sdk_(sdk), mainShareWindow_(shareWindow) {}
```

It uses the Canvas API, in which the SDK renders the shared screen directly to your window handle. The class manages the whole lifecycle of a subscription: start, resume, pause, stop, and cleanup on session leave.